# FAQ: hooks that Anthropic supplies to self-hosted Claude Code sessions

In a self-hosted environment (public beta on Team and Enterprise plans), a runner you deploy executes Claude Code cloud sessions. Anthropic's control plane may supply a session with Claude Code hooks.

**Do supplied hooks overwrite my configuration?**
No. The runner adds them alongside it. Your seeded `settings.json` and your scripts at `hooks/<name>` are not modified.

**Where do they go?**
Each script is written to `hooks/.ccr-launcher/`, a reserved subdirectory of the session's config directory. The runner registers the scripts in a separate settings file and hands that file to the session with `--settings`.

**Can I put my own files in that subdirectory?**
Host content at `~/.claude/hooks/.ccr-launcher/` isn't seeded into sessions, and the runner rebuilds the subdirectory for every session.

**What does the runner need?**
Claude Code v2.1.229 or later, since older runners ignore supplied hooks. The hooks also run `python3`, which must be installed in the runner image.

**Who writes the scripts?**
The control plane fills them from fixed constants in its own deployment. Per-session input and third-party input are never used.

**Can an operator turn them off?**
Yes. They remain subject to the managed settings that Claude Code applies. With `disableAllHooks` set there, supplied hooks don't run.

**How does `allowManagedHooksOnly` treat them?**
That setting keeps certain categories of hooks loaded, and control-plane-supplied hooks are not one of those categories.